Tomás administers telephony for a college campus. He is writing a maintenance script that reviews the places Zoom Phone has recorded for emergency services, fixes outdated entries and removes the ones for a closed building.

These operations belong to the Emergency Service Locations group. According to the granular OAuth scopes reference in the Zoom plugin for Claude, each operation has its own scope, meaning the OAuth permission string for that endpoint. Listing locations needs `phone:read:list_emergency_locations`, and getting the details of one needs `phone:read:emergency_location`. Adding one takes `phone:write:emergency_location`, updating takes `phone:update:emergency_location`, and deleting takes `phone:delete:emergency_location`. Each is written with an `:admin` or `:master` ending.

In `:admin` form, his review, fix and remove script would request:

```
phone:read:list_emergency_locations:admin
phone:read:emergency_location:admin
phone:update:emergency_location:admin
phone:delete:emergency_location:admin
```